**`MAX_THINKING_TOKENS` in Claude Code**

`MAX_THINKING_TOKENS` is an environment variable that lowers the extended thinking budget in Claude Code, which reduces cost because thinking tokens are billed as output tokens. It works on models that have a fixed thinking budget. An example value:

```bash
MAX_THINKING_TOKENS=8000
```

Adaptive-reasoning models are the exception. They ignore nonzero budgets, so a value like 8000 has no effect there, and the effort level (set with `/effort` or in `/model`) is the control to use.